De-linking is the step in which Anthropic separates a user's chats and coding sessions from their user ID, for example an email address. It applies where a user of a consumer product such as Claude Free, Pro or Max, including an account on those plans using Claude Code, has allowed Anthropic to use that data to improve Claude. The step is automatic and takes place before Anthropic uses the data.